**Batch processing looks like the easiest saving on the Claude API. Shouldn't it come before prompt caching?**

No, prompt caching heads the list. It is applied before every other cost lever, and then it stays enabled for good. An agent loop resends its whole conversation on each turn, and caching bills the already cached part at the model's cache-read rate, a small fraction of base input. Output quality doesn't drop, so there is nothing to win back by turning it off later.

In Anthropic's published runs, caching was the largest single lever on every model and benchmark measured, cutting agent-loop cost several-fold at high hit rates. Treat that as directional: unique per-request payload can never cache, so a workload made mostly of such payload saves little.